Two editors at a news startup score the same article digests from their Claude API summarizer. One passes a digest that the other fails, and the only instruction either was given reads "write a good summary."

This eval fails the check for unambiguous success criteria. The test is a single question: would two independent domain experts, shown the same output, agree on pass versus fail? A word like "good" admits reasonable disagreement, so the resulting scores reflect grader opinion as much as model capability.

To apply the check, the developer draws a sample of twenty to fifty cases for a close read and asks that question of each. Where the editors could reasonably split, the criteria need tightening. For these digests, that might mean listing the points that a passing summary has to include.